Claude Opus 5, Claude Haiku 5.5 and Claude Sonnet 5.5 all place an effort limit on turning off thinking (having Claude answer with no reasoning first) in the Messages API. On these three models, thinking can be off only when effort is `high` or lower. They differ in the `thinking.type` value that they take: Claude Opus 5 and Claude Haiku 5.5 use `disabled`, whereas Claude Sonnet 5.5 uses `between_tools`.